**Q: My team does product research, not hiring. Isn't Qode's Tracy AI Interviewer only for recruiters screening job candidates?**

No. Recruiting is one of its uses, but not the only one. According to its listing in the Claude marketplace, Tracy AI Interviewer runs one-to-one AI video and audio interviews for hiring, recruiting and candidate screening, and it is also meant for user research and customer interviews. In each case the format is a natural two-way conversation with each participant. A product team that wants to hear from its users is therefore within the stated purpose of the plugin, just as a recruiter screening candidates is.